An auction house runs an unattended overnight PHP job that turns consignors' descriptions into lot records. Its developer currently grabs the first element of `$message->content` and hopes it is text. She would rather the job stop with an error than save a blank lot.

The job uses structured outputs with a raw JSON schema, so the reply from `claude-opus-5-6` follows the schema and arrives as JSON in a text block. With the Claude PHP SDK, she can select that block by its class and throw when there is none:

```php
$textBlock = array_find($message->content, static fn ($block): bool => $block instanceof \Anthropic\Messages\TextBlock)
    ?? throw new \RuntimeException('Expected a text block in the response.');
$lot = json_decode($textBlock->text, associative: true);
```

`$message` is the result of `$client->messages->create()`. The `?? throw` branch raises a `\RuntimeException` if no `TextBlock` exists, and `json_decode()` with `associative: true` turns the text into an array keyed by the schema's property names.